**Q: I'm new to Claude's browser tools in the Messages API. I have an element like "ref_7" and want it visible on screen. Which tool does that?**

Use `scroll_to`, which scrolls an element into view. Its `target` is a `BrowserRefTarget`: an object with `type: "ref"` and a `ref` string, the element reference returned by an earlier `read_page` or `find` result.

```json
{"target": {"type": "ref", "ref": "ref_7"}}
```

The similarly named `scroll` tool works differently. It scrolls at a viewport position, and its `target` must be a coordinate target with `x` and `y` pixels. The two tools therefore split by target type: `scroll_to` takes an element reference, and `scroll` takes a coordinate.